**The `edit_document` tool**

`edit_document` performs find-and-replace in Claude Academy's example Model Context Protocol (MCP) server, written for version 1 of the MCP Python SDK. It requires `doc_id`, `old_str` and `new_str`, and modifies the entry in the in-memory `docs` dictionary in place. Because it relies on Python's built-in string replace method, `old_str` must match exactly, including whitespace.

```python
@mcp.tool(
    name="edit_document",
    description="Edit a document by replacing a string in the documents content with a new string."
)
def edit_document(
    doc_id: str = Field(description="Id of the document that will be edited"),
    old_str: str = Field(description="The text to replace. Must match exactly, including white space."),
    new_str: str = Field(description="The new text to insert in place of the old text.")
):
    if doc_id not in docs:
        raise ValueError(f"Doc with id {doc_id} not found")

    docs[doc_id] = docs[doc_id].replace(old_str, new_str)
```